# Checklist before developers sign in to a console-managed Claude Code

Run through these items in the Enterprise Admin Console before developers use Claude Code in the terminal with the organization's connection, meaning the provider or gateway on the **Connection** page.

**Helper scripts.** There are two fields to look at: **Helper script** on the **Connection** page and **OTLP headers helper script** on the **Telemetry & updates** page. Claude Code checks each script before running it. Confirm that the **Helper script** is installed on every computer, because a missing one stops Claude Code from using the connection.

**Sign-in flow.** If the gateway or Amazon Bedrock proxy uses the `broker` sign-in flow, allow browser sign-in first. Otherwise the terminal doesn't use the connection. For this case and the missing script, `/status` in Claude Code names the setting responsible.

**Commands in the JSON.** Read any `hooks` and `statusLine` entries on the **Claude Code** page carefully. They execute commands on developers' computers as managed settings, with no prompt to the developer. Check versions too: Claude Code before 2.1.336 ignores both settings while continuing to use the connection.

**Gateway-managed Claude Code.** A console that doesn't display this switch has it off, and with an identity provider it has no effect in a terminal. If it's on with **Interactive sign-in** and no identity provider, the console settings stop applying once a developer runs `/login`, and the gateway's own settings take over. Before that login, a provider set by the developer or the computer stays in use. In the same setup, computers that list the organization in `forceLoginOrgUUID` don't sign in to the gateway, and they refuse prompts unless a provider or `ANTHROPIC_BASE_URL` was set by the developer or the computer.